**Decision guide: which Claude API feature fits the job?**

**You need to check a model name before using it.** Use the Models API. It lists the available models, validates model IDs, and resolves a model alias (an alternative name for a model) to its canonical model ID.

**You want to know how large a message is before sending it.** Use the Token counting API, which was introduced on November 1, 2024. It works out the token total for a message ahead of the call to Claude.

**You have a large volume of requests and no one waiting on each answer.** Use the Message Batches API. Processing is asynchronous, and the price is half the standard API cost.

**Your input is a PDF with charts as well as prose.** Use PDF support, which lets Claude analyze the text and the visual content of the document.

**Many requests repeat the same content.** Use prompt caching to reuse it.

Those five features share one condition: none has required a beta header since December 17, 2024.

**Readers need to see where an answer came from.** Use citations, a capability launched on January 23, 2025 that allows Claude to provide source attribution for information. Plain text documents and custom content documents became supported in the Messages API on that date too.

**You want a script to manage your organization's resources.** Use the Admin API, released on November 21, 2024 for programmatic management of an organization's resources.